**Are spending limits visible to end customers under Linked billing (Claude Platform OAuth), or is that purely a developer-side matter?**

They're visible. The term to look for is *spend caps*, and they are among the things that customers of a Linked billing app see, together with an approval page and emails. For you as the app's developer, the practical point is support: when you know about the spend caps, you can help a customer who asks about one.

Treat whatever you learn about the caps as provisional. Claude Platform OAuth is a prerelease Beta Service whose behavior can change during the beta, as can its endpoints and parameters. It might not be suitable for production use.